In a Claude API app that converts an image of a metal part into a 3D model, Claude is asked to fill two roles. As producer, it models the part with the CadQuery library and creates a rendering. In the grading step, it checks that rendering against the image the user supplied, and issues lead back to modeling. This pairing of production and grading makes the image-to-CAD workflow an instance of the evaluator-optimizer pattern.